**Mac and Linux fleet, Claude for Government, nothing changed from defaults. Are shell commands in Claude Desktop Code sessions sandboxed?**

Yes. On macOS and Linux, Claude Desktop runs the shell commands of a Code session inside an operating-system-level sandbox. The application builds that sandbox from two of your organization's settings on the Config page: **Allowed network hosts** and **Allowed workspace folders**. It is in place whenever either one restricts access, so you do not need both to be restrictive, and the default configuration already qualifies. One caveat for Linux workstations: the sandbox needs the `bubblewrap` and `socat` packages, and shell commands can run outside it if either is missing or the sandbox cannot start.